**Recognizing a successful Workload Identity Federation exchange**

After posting an AWS identity token to the Claude API at `https://api.anthropic.com/v1/oauth/token`, the response body shows whether federation is configured correctly. Success is marked by a string with the prefix `sk-ant-oat01-` together with a number counted in seconds. The prefixed string arrives in the `access_token` field, and the seconds value arrives in `expires_in`.